Connecting an MCP server to Okta, Entra ID, Ping, Keycloak, or another enterprise identity provider can raise requirements and cause friction around SSO (single sign-on), tenant isolation, or admin consent flows. An operator with such experience can bring it to the Authorization Interest Group of the Model Context Protocol, whose charter lists the subject as in scope under the name enterprise identity integration.